**What is Tseha? I saw it in the Claude marketplace and couldn't tell what it's for.**

Tseha, also written Tseha.io, is listed in the Claude marketplace under the tagline "Your coding standards, live in Claude." Its listing describes it as the authoritative source of truth for an organization's development standards. Those standards are delivered directly to Claude, and the stated purpose is that generated code matches how the team actually builds. The information it supplies falls into five groups: UI components, design tokens, development standards, package definitions and component updates. The phrase "authoritative source of truth" is the listing's own description of the product.